The weekly show-and-tell thread is a habit that the Claude Code champion kit suggests to champions, the engineers who encourage their team to use Claude Code. Each Friday the champion posts one question: "What did Claude help you with this week?" Colleagues reply with screenshots and short descriptions, which are sufficient. The thread requires no preparation, no slides and no meeting, and running it takes approximately two minutes per week.